# Tome and Claude: questions and answers

These answers draw on Anthropic's customer case study about Tome, a software company whose AI sales assistant runs on Claude.

**Was Tome always a sales tool?**
No. It began in presentation software as an alternative to PowerPoint and Google Slides. When generative AI emerged, Tome added AI features such as automatic slideshow generation, and strong user growth followed.

**What do sales reps gain from the assistant?**
The case study lists three benefits. Reps save hours each day on account research, they improve their email and call conversion rates, and they generate more qualified pipeline, meaning more prospective deals that are a good fit.

**Is the assistant mainly a content generator?**
According to the case study, Tome's focus is on extracting and synthesizing insights rather than just generating content.

**How does Tome's approach differ from tracking intent signals?**
Simple intent signals are clues to possible buying interest, like job changes or website visits. Tome is described as moving beyond these in order to uncover true strategic alignment between companies and products.

**Did presentations still have a place in Tome's plans?**
Yes. Tome envisioned closing the loop between research, strategy and execution. The plan was to begin with deep research capabilities powered by Claude and expand to support sales teams across the entire journey, which runs from identifying opportunities to creating compelling presentations and understanding prospect engagement. Ves Stoyanov, Head of AI at Tome, said: "We strongly believe that AI isn't a moment, it's the future."